**Q: I've been reading through anthropics/commerce-agents. My understanding is that the merchant agent reuses the common package but still defines its own prompt and tools. Have I got that right?**

Yes. The mechanisms in `commerce_common/` (full path `commerce-common/commerce_common/`) are shared, while four pieces belong to the reference merchant agent itself: the prompt, the tools, the gates and the executor. The gates, in `merchant_agent/gates.py`, check things such as which ids a tool call may use, and the executor is `MerchantToolExecutor` in `merchant_agent/executor.py`. One more detail applies to all of the agent's tools: every tool result comes back inside `MERCHANT_FENCE`, which is defined in `merchant_agent/fencing.py`.